**I'm canceling my Claude subscription and may delete the account too. My leftover usage credits come back to my card, correct?**

No. Purchases of usage credits, the pay-as-you-go balance on Claude's Pro, Max, and Ultra plans, are non-refundable, and neither canceling the subscription nor deleting the account changes that. Credits you've already spent are never refunded. Exceptions apply where local law requires them or in cases of fraud. Separately, credits bought directly from Anthropic are refunded in a few account transitions, such as upgrading to Team in place or moving your personal account to an organization. An ordinary cancellation or deletion isn't one of those transitions.